The mock data in the customer-support breakout of Anthropic's agent-sdk-workshop repository has three parts. A knowledge base holds documented fixes. Customer records list each customer's plan tier and history. Full ticket threads contain the conversations for the open tickets. The tier-1 support agent built in this exercise works against that data as it triages each ticket and decides whether to resolve or escalate it.